**Switching Claude apps does not give a fresh allowance**

Suppose you spend a long stretch working in Claude Code and then open Claude Desktop or claude.ai to keep going. You will not find a new budget waiting there, because the earlier work has already been counted. All three surfaces (claude.ai, Claude Code and Claude Desktop) draw on a single usage limit, Claude's cap on how much you can use it before waiting for a reset.